"What's the shortest path from a Go function to Claude calling it?" wonders the developer of a ferry terminal kiosk, who has a departure lookup ready. The Anthropic Go SDK's beta tool runner, which drives the tool use loop automatically, takes three steps: define the tool, create the runner, run it.

```go
tool, err := toolrunner.NewBetaToolFromJSONSchema(
    "get_departures", "List today's ferry departures for a port", getDepartures)
if err != nil {
    log.Fatal(err)
}

runner := client.Beta.Messages.NewToolRunner([]anthropic.BetaTool{tool}, params)

message, err := runner.RunToCompletion(ctx)
if err != nil {
    log.Fatal(err)
}
```

In this code `client` is the SDK client, `getDepartures` is the kiosk's handler function and `params` is an `anthropic.BetaToolRunnerParams`. The first and third steps each return an error that needs checking. The middle step is different: `NewToolRunner` returns only the runner, so it is assigned to a single variable with no `err` beside it.